An offboarding script that removes a Claude Enterprise user from an RBAC (role-based access control) group may want to log which group was affected. If it looks for `group_id` in the response on Anthropic API version `2026-10-21`, it finds nothing, and the request still succeeds without complaint. Listing and adding group members behave the same way. The group's identifier now sits under a longer name, `rbac_group_id`.